# The Three-Step Architecture of the Windows Zoom Video SDK

The partner-built Zoom plugin in Anthropic's knowledge-work-plugins repository includes a video-sdk skill. That skill's SDK Architecture Pattern guide reduces the Windows (C++) Zoom Video SDK to one formula: "Get singleton → Implement delegate → Subscribe & use." A singleton is an object that exists once per feature. The delegate is the app's implementation of `IZoomVideoSDKDelegate`, whose callbacks receive events. According to the guide, the formula works for every feature, among them video, chat, screen share and the command channel.

Video shows the formula at work. In the code below, `sdk` is the root SDK object. The app fetches the `IZoomVideoSDKVideoHelper` from it and calls its methods, and video events arrive in `onUserVideoStatusChanged`.

```cpp
IZoomVideoSDKVideoHelper* videoHelper = sdk->getVideoHelper();
videoHelper->startVideo();
videoHelper->stopVideo();
videoHelper->switchCamera(deviceId);

void onUserVideoStatusChanged(...) override { }
```

Chat has the same shape with different names. Its singleton is `IZoomVideoSDKChatHelper`. The method `sendChatToAll` reaches everyone, `sendChatToUser` delivers a private message to one user, and chat events come through `onChatNewMessageNotify`.

```cpp
IZoomVideoSDKChatHelper* chatHelper = sdk->getChatHelper();
chatHelper->sendChatToAll(L"Hello everyone!");
chatHelper->sendChatToUser(user, L"Private message");

void onChatNewMessageNotify(...) override { }
```

The guide offers four reasons that the design works. Because each feature has a single instance, the app does no object lifecycle management. Delegate callbacks follow the observer pattern, which yields decoupled, event-driven code. Objects are arranged as a tree that the app navigates, so access patterns are predictable. Finally, the pattern is the same everywhere, a benefit the guide phrases as "Learn once, apply everywhere."